**Diagnosing a refused FHIR request**

A request for a resource that lies outside the patient compartment is refused with status 403 and the error `access_denied`. The same status appears with `insufficient_scope` when the token is valid but lacks a scope the request requires. Problems with the token itself, whether it has expired, is malformed or was revoked, produce status 401 and `invalid_token`. The `smart-auth.md` reference in Anthropic's Claude for Healthcare plugin names these three as common SMART on FHIR authorization errors.